**A 400-character phase summary comes back shorter**

If an agent in Claude Managed Agents (beta) gives a workflow phase 400 characters of explanatory text, the server cuts it down to 256. A 90-character title is reduced to 64 in the same manner. The workflow run that contains the phase follows these lengths too. The longer allowance applies to `description`, and the shorter one applies to `name`.